# The five ways to customize Claude Code

Claude Code offers five customization options: skills, CLAUDE.md, subagents, hooks, and MCP servers. They solve different problems, and picking the wrong one can add unnecessary complexity or lead a team to build the wrong thing. A useful way to learn them is to hold skills fixed and compare each of the others to skills.

A skill is a set of instructions that gives Claude task-specific expertise. It loads on demand, which means its instructions enter the conversation only when Claude matches a request to that skill. The CLAUDE.md file also holds instructions, but it loads into every conversation, always. The difference between these two is when the text is present.

Subagents differ from skills in where the work happens. An activated skill adds knowledge to the current conversation, since its instructions join the context that already exists. A subagent runs in a separate context that is isolated from the main conversation. It receives a task, works on it independently, and returns results.

Hooks differ from skills in what sets them off. A hook is event-driven and fires on events such as a file save or a tool call. A skill is request-driven and activates according to what the user is asking.

MCP servers stand apart from this comparison. They provide external tools and integrations, which puts them in a different category entirely from skills.

| Option | How it differs from a skill |
|---|---|
| CLAUDE.md | Loads every time rather than on demand |
| Subagent | Works in an isolated context rather than the current one |
| Hook | Responds to events rather than requests |
| MCP server | Supplies external tools and integrations |